Dana manages a two-chair hair salon. She pays rent and buys supplies every month, and those costs are entered in QuickBooks, yet a report summary puts her expenses at nothing.

According to the cash-flow-snapshot skill in Anthropic's Small Business plugin, this is a known trap. The QuickBooks P&L (profit and loss) summary can report expenses as zero even when real expense rows exist. A zero in that field therefore does not show that Dana spent nothing.

The skill forecasts cash over 30, 60 and 90 days and counts known fixed costs among its inputs. It tells Claude to read `../../shared/quickbooks-report-traps.md` before quoting any total from a QuickBooks summary object. To get Dana's actual expense figure, the instruction is to total the rows or use the detail call.